The per-cell honesty rules are four checks applied to every probe of a Claude model × effort cost walk, an eval-driven search in which each cell is one model at one effort level. First, a single run counts as pass/fail evidence and not as a ranking. Second, a step to higher effort is credited only after confirming that the effort dial is alive, meaning realized thinking tokens changed. Third, cost readings are treated as cache-cold. Fourth, each cell states its billing basis, the accounting method behind its cost figure.